**Error codes of List Skills (Claude API)**

`claude_code_key_creator_not_member` and `organization_on_hold` are the two error codes listed for the Claude API's List Skills endpoint, `GET /v1/skills`. Each comes with HTTP status 400. The code appears in the response body as the value of `error.details.error_code`. Apart from these two, List Skills can also return the general HTTP errors that any Claude API method can return.